**We're trying to keep our UI small. Since Anthropic already emails customers about linking and unlinking, can we skip building our own Linked billing notices?**

Build them anyway. Linked billing, the Claude API beta where a customer's Claude organization pays for your app's usage, does send emails to the customer's Admin and Billing members, but Anthropic doesn't guarantee that any email is sent or delivered. Some organizations get none at all. Tell the customer yourself whenever you unlink them, and don't count on email to let them know that they're linked. Your product matters for the second point because the approval flow returns the browser to your app with no confirmation screen after **Link and authorize**.